**Q: I'm laying out a scorecard for our Claude support chatbot. What rows belong on it, and should engineering decide them alone?**

Define them with your support team, as measurable benchmarks and goals. The criteria sort into two groups.

Task metrics show how well Claude performs the work you defined:
- query comprehension accuracy
- response relevance
- response accuracy
- citation provision relevance
- topic adherence
- content generation effectiveness
- escalation efficiency

Business-impact metrics show what using Claude for support does for the company:
- sentiment maintenance
- deflection rate
- customer satisfaction score
- average handle time

That makes seven rows for task performance and four for business results. Write detailed evaluations alongside them so that each row has a way to be measured.